`--aws-sigv4` is the curl option that signs a call to the beta Update a Memory Store endpoint for Claude Managed Agents on Amazon Bedrock with AWS SigV4. The AWS access key ID and secret access key go in `--user`, and the session token goes in the `x-amz-security-token` header. The URL ends with the ID of the memory store, a named container for agent memories.

```bash
curl https://bedrock.$AWS_REGION.amazonaws.com/anthropic/v1/memory_stores/$MEMORY_STORE_ID \
    -H 'Content-Type: application/json' \
    -H 'anthropic-version: 2026-10-21' \
    -H 'anthropic-beta: managed-agents-2026-04-01' \
    --aws-sigv4 "aws:amz:$AWS_REGION:bedrock" \
    --user "$AWS_ACCESS_KEY_ID:$AWS_SECRET_ACCESS_KEY" \
    -H "x-amz-security-token: $AWS_SESSION_TOKEN" \
    -d '{}'
```